Developers who route a Claude API conversation across models with preserved thinking face a choice when an older model cannot read newer thinking blocks: stay on the producing model for the whole conversation, or let the older model answer without that reasoning. Either way, the history should not be tailored per model. Each model receives the same `messages`, except that `role: "system"` messages are left out where a model rejects them. This is the handling for `model_binding_mismatch`, which is reasoning lost by routing.